**Q: I came over to corporate development from banking. I'm assuming the Corp Dev tear sheet in the S&P Global plugin is basically the M&A pitch profile with a new title. Am I wrong?**

Yes, the S&P Global tear-sheet skill, in Anthropic's financial-services repository, treats them as different documents. Its IB/M&A profile (investment banking, mergers and acquisitions) tells a strategic story for a pitch. The Corp Dev tear sheet is an analytical document about strategic fit: how the target's products, customers, technology and operations overlap with or complement the acquirer's.

The difference follows from the audience. Corp Dev readers already know their own company, so they look at the target with one question in mind: "should we buy this, and what would integration look like?"